The Android WebView lifecycle in the Zoom plugin's virtual-agent skill ends with a cleanup step. On exit, the app that hosts Zoom Virtual Agent closes the view and cleans references. This is the seventh of seven steps, and it is listed right after the step that routes URL actions and handoff payloads.